A graduate student suspects that he and his project already settled how to handle missing survey responses in some earlier Cowork session. He needs to find out whether a note or decision exists before reopening the matter.

The Cowork Memory plugin offers `mem-search` for this kind of lookup. The skill searches persistent memory, the context that the plugin keeps across Cowork sessions, and it supports two methods: keyword search and semantic search, the latter identified as TF-IDF. It is meant for questions such as "do we have any notes on X", "what do we know about Y" and "did we decide anything about Z", as well as the direct request "search memory for". The student can ask, "did we decide anything about missing survey responses", which follows one of those patterns.